Asking to delete Claude Code managed settings from an RBAC Group that has none does not succeed silently. A call to `DELETE /v1/organizations/claude_code/managed_settings/rbac_groups/{rbac_group_id}` for such a group fails with HTTP `404`. Because this beta API for Claude Enterprise organizations also answers `404` for a missing beta header or an organization not enabled for the beta, the error code identifies the no-settings case: it is `rbac_group_managed_settings_not_found`.